**If the law obliges Anthropic to keep a record, does that record stay under my CMEK key?**

Not necessarily. Where Anthropic is required by law to retain records, it may preserve those specific records under Anthropic-managed encryption instead of your customer-managed encryption key (CMEK). Material reported to NCMEC under 18 U.S.C. § 2258A is an example.

A legal retention requirement is one of three narrow cases. The second is exigent risk of serious harm. The third is a violation of Section D.4 of Anthropic's Commercial Terms of Service, or of equivalent terms in your other applicable agreement with Anthropic. Outside of CSAM screening, preservation requires a human reviewer's explicit decision. Every instance generates a Compliance API Activity Feed event with a reason code that conveys the purpose.